**Replaying saved Claude Fable 5.2 conversations from a different account**

*We store full Claude Fable 5.2 transcripts from one account, thinking blocks and all, and I'd like to replay them through another account for testing. Will the model see the original reasoning?*

Only if the two accounts are linked. Otherwise the API drops Claude Fable 5.2 thinking blocks that a different account produced, so the replay runs without them even though they are present in your stored `messages`.

To keep the reasoning, send each stored conversation through the account that produced it, or through an account linked to that one. If your transcripts come from several accounts, record the originating account with each conversation so the replay can be routed correctly.